"History gets mangled somewhere" is the entire ticket that a new hire inherits for a bicycle-repair help bot on Claude Haiku 5.5. It doesn't say where, for whom, or whether anyone meant it.

The bot loses reasoning because Claude Haiku 5.5 has preserved thinking: the Claude API checks each replayed `thinking` block against the conversation that produced it, and an edit to an earlier turn invalidates every block after it. A preserved-thinking migration report replaces the vague ticket with one row per cause. Four columns identify it:

```
Pattern | Site (file:line) | Traffic class | Deliberate?
```

Pattern is the kind of edit, site is the file and line in the code, traffic class says which traffic is hit, and the last column records whether the edit is intentional. Three further columns, conversations affected, first-break turn and reasoning lost, measure the damage.